**Q: Does someone always have to kick off CircleCI's Chunk by hand?**

No. Chunk, the autonomous CI/CD maintenance agent that CircleCI built with Claude, takes on tasks in three ways. First, tasks can trigger automatically, as with periodic runs that fix flaky tests. Second, a user can initiate a task, for example to fix a failed build. Third, tasks can arrive as ad-hoc prompts typed into Chunk's chat interface. Manual starts are therefore available, but they are not required for every task, since the automatic route runs without a person asking.